**Is there any Claude Tag setting that ignores the workspace and org levels entirely?**

One of the six does: `reply_mode`, which controls how Claude takes part in a Slack channel. Only the channel's own value applies, so nothing flows down from the workspace or from your organization's Slack defaults, and the value is `null` when the channel stores none. In the Claude Tag API (beta, Claude Enterprise organizations only) it's a reply mode object, and claude.ai labels it **How Claude participates**.

Treat it separately in update code as well. For most settings, sending `null` clears the value so that the channel inherits again, but `reply_mode` has its own rules when sent as `null`.